**My agent makes five API requests in one tool loop. Does the thinking from request one count against `max_tokens` in request five?**

It doesn't. On the Claude API, only thinking generated in the current request counts toward that request's `max_tokens`. That new thinking also uses the context window and is billed as output. The five requests of your tool loop belong to one turn in progress, and thinking from the earlier requests of that turn is treated differently. In request five, the thinking from requests one through four doesn't count toward `max_tokens`, but it still occupies the context window and is billed as input.